# How to give an Amazon Bedrock agent read-only memory tools

Managed Agents on Amazon Bedrock (beta) lets an agent work with memory stores attached to its session through the memory toolset. These steps limit an agent to reading.

**1. Know the starting point.** The shortest entry, `{"type": "memory_toolset_20261030"}`, turns on all memory tools with the permission policy `always_allow`. That includes the tools that change data.

**2. Sort the seven tools.** Three read: `memory_list`, `memory_read` and `memory_search`. Four write: `memory_write`, `memory_str_replace`, `memory_append` and `memory_delete`.

**3. Turn the set off, then enable the readers.** `default_config` covers every tool in the set, with defaults of `enabled` true and `permission_policy` `always_allow`. Entries in `configs` override those two settings for a single tool. Put this entry in the `tools` array of `POST /anthropic/v1/agents`:

```json
{
  "type": "memory_toolset_20261030",
  "default_config": {"enabled": false},
  "configs": [
    {"name": "memory_list", "enabled": true},
    {"name": "memory_read", "enabled": true},
    {"name": "memory_search", "enabled": true}
  ]
}
```

Name each tool once at most. A `type` field on a `configs` entry is optional, and it has to match `name` when present.

**4. Check the response.** The returned agent's `tools` has all defaults filled in. The memory toolset's `configs` contains the three entries above in the order they were sent. Had the request sent none, it would be empty.

**5. Attach a store to the session.** Enabling a tool is only half of the requirement. A thread is offered a memory tool when its own agent's entry enables it and the session has a `memory_store` resource. A writing tool would additionally need a store attached `read_write`.